# Decision guide: Claude Code is still running on an SSH host that has a time limit

You set an unattended time limit on a Linux host for Claude Desktop SSH remote sessions, yet Claude Code engines are active long after everyone left. The limit is read from `/etc/claude-desktop-ssh/settings.json`, and each device's remote server reports on that file in `~/.claude/remote/run/*/remote-server.log`. Find the latest line about the file for the device in question, skipping any that predate the file, and choose a branch.

**The log says `No unattended limit is set`.** Confirm that the file is present, then compare its key letter by letter with `unattendedLimitMinutes`.

**The log says `can't be used`.** The file has to be fixed by root. Its value must be a whole number of minutes without quotes, root must own it and the folders above it with no write access for other accounts, and it can't be on a network share. Until the fix, each remote server applies the limit that it read earlier, or only the 30-day default if it read none.

**The log never mentions the file.** This remote server came from a Claude Desktop version before 6.6395.0, so it pays no attention to the file. Update the device, then either end the old server or let Claude Desktop replace it at a later connection; it keeps running until one of those happens.

**The log shows the limit in force.** Check whether Claude Desktop is connected, because a connected app stops the count and can start work with nobody present. An automatic message, such as one from another session, can start an engine again, and an unsent message goes out at the next launch or reconnection. The limit ends that work as well, after another full period with no one connected.